**Models added to the Ruby SDK from February to April 2026**

Claude Opus 4.6 arrived in the Anthropic Ruby SDK with version 1.18.0 (2026-02-05), together with adaptive thinking. Version 1.19.0 (2026-02-07) enabled fast mode for `claude-opus-4-6`. The `claude-sonnet-4-6` model was released in version 1.20.0 (2026-02-17), and support for `claude-mythos-preview` was added in version 1.29.0 (2026-04-07).